**What am I trading off when I decide how much old thinking to keep?**

Reasoning continuity against context space. Thinking block clearing on the Claude API, the `clear_thinking_20251015` strategy in the context editing beta (header `context-management-2025-06-27`), manages `thinking` blocks from earlier assistant turns. Preserve more of them and reasoning continuity is maintained; clear them more aggressively and you free up context. Including the strategy overrides the default, which varies by model class.

Bear in mind that a turn and a block are not the same unit. A single assistant turn may contain multiple content blocks, as happens with tool use, and multiple thinking blocks, as happens with interleaved thinking.